`translate-buyer-messages` belongs to the Translate Listings for Etsy plugin in the Claude marketplace. The skill does two things: it translates an Etsy buyer's message or order note, and it writes a reply in the buyer's language. It is intended for times when a seller receives a message, a question, personalization text or a complaint in another language.